Managed Agents works with Anthropic SDK middleware at one boundary. Middleware, the code you register to intercept SDK requests and responses, runs on the calls your SDK client makes to the Managed Agents API. The model calls that the agent makes inside its loop are invisible to it. This support is in beta, with all models, on the Claude API, Claude Platform on AWS and Claude Models on Google Cloud (Anthropic managed).